On a fitness smartwatch app, coaching tips from Claude Sonnet 5.6 (`claude-sonnet-5-6`) spill past the small screen. The developer's workaround is to chop each reply after a fixed number of characters, which leaves sentences cut in half.

The recommended approach on Claude Platform is prompt engineering: writing the prompt so that it guides the model toward the desired length. Current Claude models, Claude Sonnet 5.6 among them, give engaging responses that suit rich, human-like interactions, and a developer who prefers shorter responses steers the length through the prompt.

For the watch, that means stating the target in the instructions, for example: "Give one coaching tip in a single short sentence." The developer can test different wordings in the Claude Console at https://platform.claude.com/, and can find general and model-specific advice in Anthropic's Prompting best practices guide.